**MDM keys for Design and Slides in Claude Desktop on 3P? I set `artifactsSlidesEnabled` to `true` by itself and nothing happened.**

That key needs its parent. In Claude Desktop on third-party (3P), `artifactsDesignEnabled` and `artifactsSlidesEnabled` work only while `artifactsEnabled` is `true`. To turn on both features, set all three keys in your MDM configuration or your bootstrap server response:

```json
{
  "artifactsEnabled": true,
  "artifactsDesignEnabled": true,
  "artifactsSlidesEnabled": true
}
```

To turn on only one feature, leave out the other's key. For Slides alone:

```json
{
  "artifactsEnabled": true,
  "artifactsSlidesEnabled": true
}
```

Design and Slides are off by default and require Claude Desktop 4.16336.0 or later.